**Free-form requests in, Claude's code out**

Picture a tool built on Claude Platform where your customers type whatever they want built and see the code that Claude produces. Nothing in the product narrows their requests to buttons or options, and nothing restricts the result to your own data. These users have something close to general API access to Claude and decide what it's used for. Open instructions combined with open output define a promptable offering, and this tool, a coding assistant, is a typical one. The label matters when you offer Enterprise Frontier Safeguards (EFS) or, on certain models, zero data retention (ZDR).